# The binder-gauntlet skill: why interface confidence is not enough

The binder-gauntlet skill, published in Anthropic's anthropics/life-sciences GitHub repository, is a validation and developability gauntlet for de novo designed protein binders and miniproteins. It works against any protein target. It is meant for the situation in which designs have been scored only by structure-predictor confidence (ipSAE, ipTM, pAE), and it applies both before designs are ranked, filtered or finalised and at every selection round of a design campaign, where its results steer the work.

The skill's premise is that a predictor's interface confidence is the field's standard first filter and nothing more. It supplies the remaining computational diligence that a protein-engineering or pharma team expects to see next to a table of designs, in three parts:

- **Part A** gathers evidence, with controls, that the binding claim survives checks the design loop did not optimise against.
- **Part B** profiles the developability of each design.
- **Part C** is an honest dossier that says what was not checked.

Part A rests on the principle of independence. A check adds evidence only if the design loop did not optimise against it, so the skill prefers predictors, seeds and physics terms that lie outside the design objective, and it asks Claude to say which checks are independent and which are not.

Part B is deliberately restrained about verdicts. According to the skill, no validated computational developability gauntlet exists for miniproteins, and antibody rules such as TAP do not transfer. Pass/fail is therefore used only where the literature gives a threshold. Everywhere else the skill shows descriptors, compares them to reference proteins if any are available, and invents no cut-offs.

Although target-agnostic and tool-agnostic, the skill names common open tools and literature thresholds.